**Q: We index earnings reports and contracts. Does Voyage AI have models tuned for those fields, and can I shrink their vectors to 512 like with voyage-4?**

There is a model for each field, but neither offers 512 dimensions. `voyage-finance-2` is optimized for finance retrieval and RAG (retrieval-augmented generation), and `voyage-law-2` is optimized for legal retrieval and RAG. Both produce 1024-dimension embeddings only, without the 256, 512, and 2048 options that `voyage-4` has.

Their context lengths differ. `voyage-finance-2` accepts 32,000 tokens, which is the figure to use for the earnings reports. `voyage-law-2` has a shorter limit of 16,000 tokens, so keep that in mind for long contracts.

Both are listed among Voyage AI's previous-generation text embedding models. MongoDB's model lifecycle documentation gives each one's status and recommended replacement.